**Troubleshooting: debate simulator artifacts in Claude**

An artifact is an interactive tool that Claude builds in a conversation. These entries cover a debate practice artifact that uses Claude while it runs.

**A request appeared when the simulator first tried to use Claude.**
This is expected. Whether the artifact may use Claude is your choice, and the request is shown the first time it does so. Allow it if you want the simulator to draw on Claude's reasoning, which is how it produces counterarguments and assesses your replies in real time inside the tool.

**I assumed the opponent would read from a fixed script.**
A simulator that uses Claude does not rely on pre-written responses. It generates counterarguments on demand, and they adapt to the specific position you take.

**The opposing arguments are too easy to knock down.**
Check what your prompt asked for. A prompt for this kind of artifact can request the strongest possible opponent and a genuinely tough challenge. State that you want the best case for the other side and not weak strawman arguments, meaning feeble versions of a view that are simple to defeat.

**The design looks generic.**
Give Claude something to work from. Name brands or design works that you admire, describe your aesthetic preferences, or paste code snippets from designs you like. The prompt in the Claude Academy debate example asks for an offwhite design with a grayscale foundation, desaturated watercolor punctuation, blueprint grids and paper textures, and sums up the direction as "editorial refinement meets architectural drawing."